Kenji, a computer science student, opens an empty C++ file for his first Zoom video project on Linux. He needs to create the main object, destroy it at the end and receive session events, but he doesn't know which files declare those pieces.

Three headers of the Zoom Video SDK for Linux cover them, according to the Zoom plugin in Anthropic's knowledge-work-plugins repository:

```cpp
#include "zoom_video_sdk_api.h"              // CreateZoomVideoSDKObj, DestroyZoomVideoSDKObj
#include "zoom_video_sdk_interface.h"        // IZoomVideoSDK
#include "zoom_video_sdk_delegate_interface.h" // IZoomVideoSDKDelegate
```

`zoom_video_sdk_api.h` provides `CreateZoomVideoSDKObj` and `DestroyZoomVideoSDKObj`. `zoom_video_sdk_interface.h` provides `IZoomVideoSDK`, the main singleton object for session creation, callbacks and features. `zoom_video_sdk_delegate_interface.h` provides `IZoomVideoSDKDelegate`, the interface of event callbacks for session events. Kenji puts all three lines at the top of his file.